**Summarizing only what happened since a given day**

To see what a Slack channel discussed from a certain day onward, state that day in your request so the summary has a clear limit. A message such as `@Claude catch me up on this channel since Monday.` does this. It is a one-off catch-up prompt for Claude Tag, which reads the channel's history and replies with a recap bounded by the time window you named.